Given a choice between polishing one sentence of a prompt and adding a whole new rule, an example plan for hill-climbing a Claude-powered app on a fixed eval takes the new rule. A rewritten section would also qualify. The plan begins by moving among tool descriptions, the system prompt and `effort`, looking for the lever with room to improve. Throughout, the test for a candidate edit is whether its effect would be large enough to be told apart from noise in the scores, a threshold called the eval's noise floor.